**Stopping crash reports and product analytics from Claude Desktop**

Crash and error reports, called essential telemetry, and product analytics, called non-essential telemetry, flow from Claude Desktop by default when the Enterprise Admin Console manages it. Using the console doesn't alter the telemetry categories, their keys, or the egress hosts. Starting with Claude Desktop 20.3155.0, certain data terms held by the organization can switch off the essential kind as well. Otherwise, both kinds stay on until an administrator disables them, and the place to do that is the **Telemetry & updates** page.